**Q: We made a Console Admin API key months ago and only enabled the Compliance API today. Shouldn't the old key now read the Activity Feed?**

It won't, because timing decides the scope. A Console Admin API key, which an organization admin creates in Claude Console, is a valid way to get Activity Feed access in the Compliance API. However, the key carries the `read:compliance_activities` scope only if the admin creates it while the Compliance API is enabled for the organization. Your key predates enablement, so it lacks that scope. Have an organization admin create a new Admin API key in Claude Console now that the Compliance API is on, and use that key for the feed.